`skills=[...]` is the keyword argument that attaches skills when the Python SDK creates a Claude Managed Agents (beta) agent. Each element is a dictionary referencing one skill, a reusable package of domain expertise. Below, an agent on `claude-opus-5-6` receives Anthropic's pre-built `xlsx` skill by name and a custom skill by its Skills API ID, with `version` set to `"latest"`.

```python
agent = client.beta.agents.create(
    name="Financial Agent",
    model="claude-opus-5-6",
    system="You are a financial analysis agent.",
    skills=[
        {"type": "anthropic", "skill_id": "xlsx"},
        {"type": "custom", "skill_id": "skill_abc123", "version": "latest"},
    ]
)
```